For a weekend hackathon, a team built a tool that has Claude draft captions for sports highlights. They gave their credential a short lifetime because the project was meant to be thrown away. A local club now wants to keep using the tool all season, and a teammate goes looking for a way to push the end date back.

There isn't one. A Developer API key, the secret that lets code call the Claude API, gets its lifetime from the **Expires** setting chosen at creation in the Claude Console, and that setting can't be changed afterward.

To get a longer lifetime, the team opens `platform.claude.com/keys/api-keys`, clicks **Create key**, and picks an **Expires** value that covers the season. They copy the new key when it appears and set it where the SDK reads it:

```bash
export ANTHROPIC_API_KEY="sk-ant-..."
```